**Estimating security review usage in a Claude Code session**

To estimate how much automatic security review a session will trigger, count two things: the turns in which files changed and the commits that Claude made. Each such turn costs about one review call. Each commit gets one deeper review, which is agentic and can run for several model turns. This is the usage pattern of Claude Code's security-guidance plugin, and its caps bound the total. Commit and push reviews are limited to 20 per rolling hour, while end-of-turn reviews are limited to 30 changed files per turn and three consecutive firings.